**I know crypto well but I'm no accountant. Is the tres-tx-story write-up meant for someone like me?**

Yes, you're the reader it targets. The tres-tx-story skill in the TRES Finance plugin for Claude Code tells Claude to imagine explaining a transaction to someone who understands crypto but not accounting. It names jargon to avoid, such as "balanceFactor" (the data field that marks an inflow or outflow), "sub-transaction" and "FIFO". In their place it asks for everyday words like "sent", "received", "paid as gas" and "swapped X for Y". The skill's own example ends this way: "Net result: you traded stablecoins for ETH at roughly $2,476 per ETH."